Each entry in `context_management.applied_edits`, the Claude API response array that reports context editing (beta) activity, has fields that depend on the strategy. A `clear_thinking_20251015` entry, for thinking block clearing, holds `type`, `cleared_thinking_turns` and `cleared_input_tokens`. A `clear_tool_uses_20250919` entry, for tool result clearing, holds `type`, `cleared_tool_uses` and `cleared_input_tokens`.

```json
[
  {
    "type": "clear_thinking_20251015",
    "cleared_thinking_turns": 3,
    "cleared_input_tokens": 15000
  },
  {
    "type": "clear_tool_uses_20250919",
    "cleared_tool_uses": 8,
    "cleared_input_tokens": 50000
  }
]
```